A game studio generates its AWS KMS key policy from a script. One input is still manual: someone opens the Claude Console, clicks through each workspace that produces character dialogue, and pastes an identifier into a spreadsheet that the script reads.

That identifier is the workspace's compartment ID, which a customer-managed encryption key (CMEK) policy on Claude Platform uses to name the workspaces allowed to use the key. It is available programmatically: the Get Workspace endpoint returns it in the `compartment_id` field. The script can call Get Workspace for each workspace that uses the key, read `compartment_id`, and place the values in the policy's `kms:EncryptionContext:anthropic:compartment_uuid` array. This is the same ID that the Console shows as **Compartment ID** under **Encryption key** on the Data retention page, so the spreadsheet step can go.